Claude Tag declines work that would go over a spend limit; it never silently cuts the work short. A user who gets blocked can request more from their admin without leaving Slack. The alert states the cause of the block, which is either the limit or the available balance. Claude Tag is Anthropic's Slack integration, available in beta on Team and Enterprise plans.